**Is it right that Anthropic's support for the Garvan Institute came in the form of Claude credits? And when was that announced?**

Yes, that is correct. Anthropic announced its collaboration with the Garvan Institute of Medical Research, an Australian biomedical research institute, in March 2026. Under the collaboration, Anthropic provided what it calls a significant investment in Claude credits. The stated purpose of those credits was to support Garvan's genomics research, one of the three areas, along with immunology and cancer, in which the institute has deep expertise.